Anthropic runs Claude Platform on AWS, an offering that makes the full Anthropic platform experience accessible from an AWS account. What comes with it includes the Messages API, Agent Skills, code execution and beta features. The Claude models behind it run on Anthropic-managed infrastructure. That arrangement separates it from Amazon Bedrock, another way to use Claude through AWS, where the inference stack is operated by AWS.